A veterinary clinic software vendor wants its customers' Claude usage billed to each clinic's own Claude organization. One engineer proposes stamping a beta flag on every outgoing API call "just in case," while another wonders whether the flag is needed at all.

The feature in question is linked billing, part of Claude Platform OAuth and available in beta on the Claude API. Its beta header value is:

```
user-profiles-billing-2026-10-01
```

The requirement is narrower than the first engineer assumes. Only requests that send `billing_policy` need this header, so the team adds it to those calls and can leave it off the rest. Supported models include `claude-opus-5-6`, `claude-sonnet-5-6` and `claude-haiku-5-5`. Because Claude Platform OAuth is prerelease software, its endpoints, parameters and behavior can change during the beta.